Tool integration, context sharing and task delegation between agents are among the capabilities that Model Context Protocol (MCP) and the Agent-to-Agent protocol (A2A) enable in a multi-agent system. Anthropic and Google Cloud show how the two standards do this in practice, with Claude on Vertex AI, through real-world examples and live demonstrations. That on-demand webinar is called "Deploying multi-agent systems using MCP and A2A with Claude on Vertex AI".